For tricky structural questions, a home-renovation estimator should be able to consult a second model, and its developer does not want it handing work to helper agents.

The `multiagent` field of CreateAgent in Claude Managed Agents (beta, header `anthropic-beta: managed-agents-2026-04-01`) controls this. With type `multiagent_20261001` it has three optional members, each `{"type": "enabled"}` or `{"type": "disabled"}`. Their defaults differ: `workflows` and `subagents` are on unless disabled, while `advisor` is off unless enabled, and an enabled `advisor` requires a `model`. The estimator therefore has to flip all three:

```json
"multiagent": {
  "type": "multiagent_20261001",
  "workflows": { "type": "disabled" },
  "subagents": { "type": "disabled" },
  "advisor": { "type": "enabled", "model": "claude-opus-5-6" }
}
```

Omitting `workflows` or `subagents` would leave them enabled. Code that reads existing agents should also expect a different value, since an agent may carry the older `coordinator` type instead.